**`"connected":false` in Agent Battle's relay status**

A relay status of `"connected":false`, seen while the Minecraft bot is reachable locally, means the bot's outbound WebSocket to the event server is down. Agent Battle's `cwc-fix` command (anthropics/cwc-workshops) points to the `[relay]` lines in `/tmp/mc-bot.log` for the cause. Lines reading `reconnecting in Ns` show that the bot is retrying. If the event server is up, the advice is to wait about 30 seconds and to run `./setup.sh --restart` if the connection is still down.

```bash
grep '\[relay\]' /tmp/mc-bot.log 2>/dev/null | tail -10
curl $EVENT_URL/api/config
```